The database behind a coding tutor app has one text column per chat turn, so its developer planned to save just the words of each reply and rebuild `messages` from those strings. The app calls `claude-opus-5-6` on the Claude Messages API and grades student projects with an async tool, meaning that the slow grading call gets a `"running"` result first and its outcome in a later message.

A string per turn loses too much. A response can have thinking blocks as well as `text` and `tool_use` blocks, so an async tool loop should store each response's whole `content` in `messages`. The sample Python loop based on the tutorial "Build an async tool loop" does this, even though it leaves out the `thinking` parameter. The API reads a call's state only from the conversation, so the stored history has to keep those blocks.